Connecting the Google Calendar connector to Claude takes three steps in claude.ai:

1. Open the Connectors directory at claude.ai/customize/connectors.
2. Find **Google Calendar**, select it to open its page, and select **Connect**, **Connect to Claude**, or **Add**, whichever the page shows.
3. Sign in to your Google account and grant the requested permissions.

After sign-in finishes and you're back in Claude, Google Calendar is listed at claude.ai/customize/connectors/yours with no **Connect** button. On Team and Enterprise plans, an Owner or Primary Owner must enable the connector for the organization first.